A full account plan written by Claude from Common Room data opens with an Executive Summary and an Account Overview, then moves through a Stakeholder Map and an Engagement Analysis. If a web search was run, Recent News comes next, giving findings with their sources and dates. Opportunities, Risks and Prioritized Action Items close the document. This order is fixed by the output template of the `generate-account-plan` command in the Common Room plugin, part of anthropics/knowledge-work-plugins.